**Undetected dead terminal hosts in older Claude Code releases**

A background session's terminal host process could die in Claude Code without the background service noticing, because the dead process still passed all of the service's liveness checks. From the shell, `claude attach <id>` hung with no error message, and opening the session left `opening… · esc to cancel` displayed without end. This behavior belonged to versions earlier than v2.1.247.